A museum's audio-guide team wants Claude to answer every visitor question in a warm voice and in three sentences at most. Inês, their developer, has been copying those standing instructions to the front of each visitor's question.

The Claude Messages API has a dedicated place for such instructions, called a system prompt. To include one in a `POST /v1/messages` request, Inês can use the `system` parameter. It is a top-level parameter, meaning that it sits in the request body beside `messages` and `max_tokens`. She moves the text about tone and length into `system`, and the `messages` array is left to hold the conversation itself:

```json
[{"role": "user", "content": "Who painted the ceiling in this hall?"}]
```

Each visitor's question then travels as an ordinary `user` message, without the instructions pasted in front of it.